A travel coordinator asks Claude Duet to look up a booking on a hotel site that has no connector. The site wants a login, and his first instinct is to paste the password into the conversation. He doesn't need to. For sites without a connector, Claude Duet, which is in research preview, uses its own browser in the cloud, and it has a separate route for passwords.

When a site asks for one, he types it into a separate form on his device. That form sends the password straight to the browser, an arrangement designed to keep it out of his chat with Claude Duet. While browsing, Claude Duet also aims to follow whatever rules a site sets for agents.